EFS Transcripts on Claude Platform omit four parts of the platform company's setup when a customer holds their own bucket under Enterprise Frontier Safeguards (EFS):

- the system prompt
- tool definitions
- MCP server definitions
- output schemas

The platform company, which sends the customer's requests through a linked workspace, should let the customer know about these omissions ahead of time.